Subagents are agents that have their own context window, tools and instructions and that are orchestrated by a coordinator. In its October 22, 2026 article on when to fold subagents into the main agent loop, Anthropic describes them as a core component of agent design and says they are effective at verification, parallel work and modular permissioning. Anthropic also says it uses subagents in many of the agents it builds with Claude Platform, giving its multi-agent research system as an example.